**Q: resolVI is already spatially aware, so I can call the niche abundance function without building any neighbor graph first, correct?**

No. Niche abundance analysis, which examines how cell type neighborhoods differ, requires a spatial neighbor graph. The spatial transcriptomics reference in the scvi-tools skill of the Bio-Research plugin (anthropics/knowledge-work-plugins) builds that graph first with squidpy (`sq`), using `coord_type="generic"`, and only then calls `differential_niche_abundance` on the trained resolVI model with `neighbor_key="spatial_neighbors"`:

```python
sq.gr.spatial_neighbors(adata, coord_type="generic")

niche_results = model.differential_niche_abundance(
    groupby="resolvi_celltype",
    group1="T_cell",
    group2="Tumor",
    neighbor_key="spatial_neighbors"
)
```

In this example `resolvi_celltype` is the column of resolVI's predicted cell type labels, and `T_cell` and `Tumor` stand in for whichever two groups you want to compare.